Testing the Dev Container Feature that installs the Claude Code CLI takes a single command:

```bash
devcontainer features test -f claude-code .
```

Here `claude-code` names the feature from the anthropics/devcontainer-features repository on GitHub. The `devcontainer` command belongs to the dev container CLI (https://github.com/devcontainers/cli), which the repository's README names as the way to build the feature as well as test it.